Clangd LSP is a Claude Code plugin built around clangd, the official LLVM/Clang language server for C and C++. Once the plugin is installed, the language server activates automatically when C or C++ files are opened. One condition applies: the plugin requires clangd itself to be installed on the system, so installing the plugin alone is not enough for the automatic activation to work.